**Q: A teammate told me Anthropic's ready-made Agent Skills in the Claude API cover only slides. We need spreadsheets and PDFs too. Is he right?**

He's missing three of them. Anthropic supplies four pre-built Agent Skills (packaged expertise that extends Claude) in the Claude API:

| Skill ID | Format | What it does |
|---|---|---|
| `pptx` | PowerPoint | Creates and edits presentations |
| `xlsx` | Excel | Creates and analyzes spreadsheets |
| `docx` | Word | Creates and edits documents |
| `pdf` | PDF | Generates PDF documents |

For your project, `xlsx` handles building and analyzing spreadsheets, and `pdf` produces the PDFs. Pay attention to the verbs: `pptx` and `docx` are described as creating and editing, while `pdf` is described as generating documents.